**Q: Box being named in the Claude for Financial Advisors plugin's storage list doesn't mean it's hooked up in my session, right?**

Right. In Anthropic's Claude for Financial Advisors plugin, the file `partials/connectors/storage-examples.md` names Google Drive, Box, Dropbox and Microsoft 365 as example document stores, the places where a firm may keep its files. That list says which stores exist, never which are connected.

The file tells Claude that whether a store is connected in a session is settled only by looking for that store's tools. For Box, Claude is meant to check for Box's tools in the session. The instruction covers both answers: Claude should never report a store as connected, or as not connected, because it appears on the list.